The directory listing is what an author manages after submitting an MCP connector to the Claude directory. Managing the listing lets the author track two things: the review status of the submission and the feedback left by Anthropic's reviewers. Review starts with an automatic policy scan that by default approves the server as a Community connector, and some listings may later be escalated to Verified review.